**I'm new to this and trying the Cookbook recipe where Haiku reads Apple's PDFs. I see `import fitz` but nothing called fitz in the install line. What do I actually install?**

`fitz` is the name under which PyMuPDF is imported, so the install line already covers it. The Claude Cookbook recipe "Using Haiku as a sub-agent" is written in Python and installs four packages: `anthropic`, `IPython`, `PyMuPDF` and `matplotlib`.

```
%pip install anthropic IPython PyMuPDF matplotlib
```

After that, import PyMuPDF as `fitz` and create the Claude API client from the `anthropic` package:

```python
import fitz
from anthropic import Anthropic

client = Anthropic()
```

The recipe uses `fitz` to open the earnings PDFs and render their pages, and it sends requests to Claude Haiku 5.5 and Claude Opus 5.5 through `client`.